**Finding a tool's arguments while deciding whether it may run**

To approve or refuse a tool call based on its arguments, a Claude Code mod's hook has to read them from the event object it receives as `e`. In a hook for `tool.check`, the event where that decision is made, the arguments are grouped under one field, so a Bash call's command is read as `e.input.command`. The field that contains them is `e.input`.

```javascript
on('tool.check', { tool: 'Bash' }, async ($, e, next) => {
  $.ui.log(e.input.command)
  return next(e)
})
```